**Work that continues after the laptop closes**

A user who wants to hand Claude requests as they think of them, have several pieces of work proceed side by side, and shut their laptop without halting anything is describing the new version of Claude projects (beta). There, everything goes through one conversation. Claude divides what was asked into threads that run in parallel in the cloud, and it reports back on what has finished and what still needs the user.